On Monday a new budget analyst joined Ingrid's organization and received no Claude access. Ingrid, an organization owner, is puzzled, because she can see ten empty places on a different tier and expected the system to use one of them.

Claude for Government does not spill people over into another seat tier. When someone joins, it first looks at the tier one of their directory groups is mapped to, and then at the tier marked **New members start here** on the Tiers page. If that mapped or marked tier is full, the person gets no seat, even if another tier has one free. Ingrid can confirm the cause on the **Seats** page by checking whether **Assigned** has reached **Limit** for the analyst's mapped tier, or for the marked tier if no group mapping applies to the analyst.